# Fixing "This workspace is connected to a different Claude organization"

The Claude Tag error "This workspace is connected to a different Claude organization" is resolved by connecting an account from the Claude organization that the Slack workspace is paired with:

1. Sign out at claude.ai if your browser is signed in to a different Claude account.
2. Send `@Claude` a DM in Slack.
3. Select **Connect Claude account**.
4. Sign in with an account from the paired organization.

To use your own organization in that workspace instead, you have to ask a Slack workspace admin.